A marketing analytics firm runs report-writing agents overnight on self-hosted Claude Managed Agents. When one misbehaves at 3 a.m., it keeps going until someone wakes up and stops it. A developer has started sketching a script to halt problem agents.

Risk detection, the self-hosted Claude Managed Agents feature that checks recent sessions for risks, can pause agents on its own through a setting called **Auto-pause**. With risk detection already on, the developer opens the **Risk detection** page in the console on the server, clicks **More actions**, turns on **Auto-pause**, and confirms.

The firm should weigh the effect first. A pause stops every running session of the agent, blocks new ones, and ends the sandboxes of all its sessions. An administrator restores the agent by clicking **Resume** on the agent's page, but the sandboxes don't return.